**Q: I assumed the Claude Academy Vertex AI course was just lessons with nothing to check my understanding. Is there any testing, and do I get something to show for finishing?**

The course does test you. "Claude with Google Cloud's Vertex AI" contains nine quizzes. Eight of them close the eight topic modules, one quiz per module, covering API access, prompt evaluation, prompt engineering techniques, tool use, Retrieval Augmented Generation, features of Claude, the Model Context Protocol, and agents and workflows. The ninth is the final assessment quiz, which comes after the last module. As for something to show, the course offers a completion badge.